**Checking that the id landed in the right place**

Noor builds tools for a newsroom. Her Model Context Protocol (MCP) server fills an article's id into a block of instructions for Claude, and she suspects that the id ends up in the wrong spot. So far she has been adding print statements to see the finished text.

The block is an MCP prompt, a pre-built template that returns a list of messages, and the MCP Inspector displays its output. It shows exactly what messages will be sent to Claude, including how parameters get interpolated, meaning inserted, into the prompt text. Noor opens the Prompts tab, selects her prompt and provides the required parameter. Her Python template contains these lines:

```python
prompt = f"""
The id of the document you need to reformat is:

{doc_id}
"""
```

The Inspector shows the resulting message with her value in place of `{doc_id}`.